Conversations held with Claude in Word on one computer do not show up on a second one, because chat history never syncs between devices. It lives in the local browser's IndexedDB storage. Someone who reinstalls the add-in, or moves between Claude add-ins, finds that the history has not been removed by either action. To wipe the local copy, that person opens Settings in Claude for Word and clears it, which is possible whenever they like but does not delete what Anthropic keeps.